**Keeping a skill scan from running away**

Large directory trees can make a search for skills run out of control. Limits on the search prevent that, and example values are 4-6 levels of depth and 2000 directories at most. It also helps to leave out folders like `node_modules/` and `.git/`, where skills won't be found. Honoring `.gitignore` is an optional measure that keeps build artifacts out of the search. Together these are the practical scanning rules for an agent that discovers Agent Skills.